The intake in the pia-generation skill, from Anthropic's claude-for-legal privacy-legal plugin, comes before any drafting of a Privacy Impact Assessment. Claude is told to get answers from the product team, and a conversation is fine since the questions are not a form to send them. The "What and why" group asks what the feature, product or change is; what problem it solves for users; which specific personal data fields it touches; whether any collection is new; and whether the processing is storage, analysis, sharing or automated decisions.